**Q: Our team's workflow is honestly a bit odd, and I doubt any template fits it. Would I have to pick one anyway before Claude can build something in Fibery?**

No. The Fibery plugin for Claude lets you explain the process in your own words, and its listing explicitly includes "a process no template covers" among the things you can describe. The other examples it gives are sprints and bug tracking, a content calendar and a company wiki. There are also two other starting points. You can begin from a process doc, or from a ready-made recipe like Shape Up. For an unusual workflow, describing it yourself or supplying a process doc are both supported routes into Fibery.